**Q: First time using Claude's Plugins API. How do I pass my key and the version when I upload a marketplace zip for checking?**

For Validate Plugin Marketplace Archive (`POST /v1/organizations/plugin_marketplaces/validate_archive`), send the key as a bearer token and add the version header:

```bash
-H 'anthropic-version: 2026-10-21' \
-H "Authorization: Bearer $ANTHROPIC_API_KEY"
```

Use an Admin API key with the `read:plugins` or `write:plugins` scope. The scopes `read:org_audit` and `read:compliance_org_data` do not grant access. The header `anthropic-beta: ce-plugins-2026-09-01` is accepted but not required, and a request that leaves it out must send `anthropic-version`. Check your organization type as well: the Plugins API is available to Claude Enterprise organizations only, and not to Claude Platform (Claude Console) organizations or organizations with HIPAA readiness enabled.